`workflow_run.error` may or may not point to a run, depending on what failed. This Claude Managed Agents (beta) event covers errors in a dynamic workflow run as well as starts that the server refused. Its `workflow_run_id` identifies the affected run, or is `null` when no run was created. Its `error` object has `type` and `message`, the same fields found in `result.error` on `workflow_run.status_ended`, the event that ends a run.